Before counting on a stronger model's advice, a developer needs to know how often the working model actually asks for it. For Claude Sonnet 5.5 with a Claude Opus 5.5 advisor, the rate was low: none of 20 problems at its default `high` effort, and 3 or 4 of 20 at `xhigh`, always on the attempts that took the most turns. Anthropic measured this on September 24, 2026, with a single attempt per SWE-bench Pro problem. The mechanism under test was the advisor tool.